**Should I change Claude models or change effort? I never know which knob to turn first.**

It depends on which side of the cost-and-quality balance hurts. Effort is a level you choose for each Claude Platform request, and like model choice it trades cost against intelligence.

When quality is acceptable and the bill is the problem, stay on the model you already use and try a lower effort level.

When quality is the problem, first ask whether you turned effort down earlier. If you did, put it back where it was. If you never lowered it, move up one model tier, for example from Claude Sonnet 5.5 to Claude Opus 5.5, and run that model at its default effort.